**Tracking per-key usage to spot a leaked key**

Spotting a leaked Developer API key calls for usage data that includes requests without OpenTelemetry spans, because a caller can leave spans out by turning off the `traceparent` sampled flag. Claude API usage for such requests is still counted elsewhere, typically within 4 hours. That count is in the Usage and Cost Analytics API, where grouping by `api_key_id` shows how much each key is used.